RPM limits on Claude Managed Agents (beta) count requests per minute to the Managed Agents endpoints, with each organization getting its own allowance. They are separate from the token limits of the Messages API. That separation covers the endpoint calls only. When a model runs inside a session, its inference still draws from the organization's standard ITPM/OTPM limits, the per-minute limits on input and output tokens, so a session's token use counts against that standard allowance.